"Looks stuck. Try again?" appears in an apartment comparison app whenever its thinking counter holds still for a few seconds. Renters tap it, abandoning requests that were about to produce a good answer from Claude Sonnet 5.6.

The counter adds up `estimated_tokens` values, which the Claude API includes in streamed `thinking_delta` events when the request sends the `thinking-token-count-2026-05-13` beta header. Estimates in this beta feature arrive at irregular intervals, so a gap between two of them doesn't mean that the response has stalled.

The prompt shouldn't be tied to the counter. The app can leave the last total on screen until the next estimate comes. If it needs an inactivity timer, it should reset that timer on every stream event, since the API keeps the stream open during thinking with events that carry no text, such as empty `thinking_delta` events.